**What does Audience Strategies actually do with its interview transcripts in Claude, step by step?**

For its annual "State of Electronic Music" report, the Audience Strategies team uploads transcripts from otter.ai to dedicated Claude projects. It then runs a series of prompts, and Anthropic's case study lists four things Claude does in response. Claude generates high-level summaries of the key takeaways. It categorizes insights according to the report's sections, which are economic impact, cultural significance and policy challenges. It extracts quotes that capture unique perspectives. Finally, it looks across multiple interviews and identifies emergent themes.